The circuit breaker of Inference hooks (Claude Enterprise only) reacts to sustained webhook failures, meaning calls without a valid verdict, that are attributable to your AI security server. A trip stops enforcement: Anthropic ceases contacting the server, and the organization's failure handling setting governs all requests. Each trip adds one `inference_hooks_circuit_breaker_tripped` activity to the Activity Feed. Per-request Inference hooks activities are not recorded while the breaker stays tripped, so that single entry is all the feed holds about the window.